A startup founder lets Claude work in auto mode, which reduces friction for low-cost reversible work such as file edits, research and planning. He asks for a promo video and wonders whether credits will be spent before he sees anything.

The `quickdesign` skill, which covers Claude's use of the `quickdesign` media CLI, keeps confirmation gates even in auto mode, because paid AI generation is neither low-cost nor reversible. Before any video generation, Claude shows a plan summary listing Type / Model / Duration / Cost / Script.

In normal mode, Claude waits for an explicit "go". In auto mode, it proceeds immediately while keeping the plan visible above the bash call, so the founder can kill the task before the spend completes. In either mode, the plan must arrive before the bash invocation, never after.